While reading back a Claude Managed Agents deployment, a curriculum designer notices that its grading criteria are full of pound signs and bulleted lines, whereas another deployment's criteria are a single paragraph. He worries that one of them is in the wrong format. Neither is. In the `anthropic_beta_deployments` data source of the Anthropic Terraform provider, `items.initial_events.user_define_outcome.rubric.text.content` holds the rubric content as plain text or markdown, and the grader treats it as freeform text.

The rubric says how to grade the outcome defined in the `user_define_outcome` event, which is among the events sent to each session immediately after creation. `content` is a read-only String under the rubric's `text` form. A rubric can instead be a file reference, in which case `rubric.file.file_id` gives the ID of the rubric file.